Ingrid, a consultant, has used a personal Claude account under her work email address. Her firm has now invited her to its Claude Team organization, and she is preparing to download her history and paste it into new chats. She doesn't need a data export for this. A user joining a Claude Team or Enterprise organization can bring much of their personal work directly into the organization's workspace.

Two limits apply. Not everything moves, and the move is possible only if the personal account and the organization use the same email address. Ingrid meets that condition; a colleague who signed up under a different address does not. The Claude Help Center article "Move your personal Claude account to a Team or Enterprise organization" gives the details.